Five headings and a summary make up the deadline report in Anthropic's ip-legal plugin (claude-for-legal repository). Assets that have lapsed or are in a grace period come first under 🔴. Next are those due within the window of N days (⏰), those upcoming beyond 30 days but still inside the window (🟡), those managed by an agent (🌐) and those whose deadline is unknown (❓). The summary counts tracked assets and in-window deadlines and states the last audit date. This layout is the output of `/ip-legal:portfolio --report`.